**I looked for something like `message.cached?` or `message.cache_hit` on the response object from the `anthropic` gem and found nothing I recognized. Where is prompt cache activity reported?**

Look under `message.usage`, the token usage part of the response. The Anthropic Ruby SDK has two fields there for checking whether a Claude API request hit the prompt cache: `cache_creation_input_tokens` and `cache_read_input_tokens`.

```ruby
message = client.messages.create(
  model: :"claude-opus-5-6",
  max_tokens: 16000,
  system_: [
    { type: "text", text: long_system_prompt, cache_control: { type: "ephemeral" } }
  ],
  messages: [{ role: "user", content: "Summarize the key points" }]
)

puts message.usage.cache_creation_input_tokens
puts message.usage.cache_read_input_tokens
```

Print both values for requests that carry a `cache_control` marker, including a repeat of the same prompt, to verify that hits are happening.